**Q: Can someone give me a full curl command for redacting a memory version on Bedrock? I can't work out what JSON to send in the body.**

The example call sends no body at all. For the beta Redact a Memory Version endpoint of the Claude API on Amazon Bedrock, it is a plain POST in which the path identifies the target:

```bash
curl https://bedrock.$AWS_REGION.amazonaws.com/anthropic/v1/memory_stores/$MEMORY_STORE_ID/memory_versions/$MEMORY_VERSION_ID/redact \
    -X POST \
    -H 'anthropic-version: 2026-10-21' \
    -H 'anthropic-beta: managed-agents-2026-04-01' \
    --aws-sigv4 "aws:amz:$AWS_REGION:bedrock" \
    --user "$AWS_ACCESS_KEY_ID:$AWS_SECRET_ACCESS_KEY" \
    -H "x-amz-security-token: $AWS_SESSION_TOKEN"
```

Set `MEMORY_STORE_ID` to the `memstore_...` ID of the memory store that holds the version, and set `MEMORY_VERSION_ID` to the `memver_...` ID of the version to redact. The remaining variables are your AWS region, access key ID, secret access key, and session token.